# How to bound memory in the commerce-agents reference agents

The shopping and merchant reference agents in anthropics/commerce-agents limit what they remember in code. These steps follow that design.

1. **Identify the subject.** Memory is kept for the shopper's `user_id` or the operation's `merchant_id`, as set by `memory_subject` in each role's `executor.py`.

2. **Send both write paths through validation.** Facts arrive through the `save_memory` tool or through post-turn extraction, and each one passes `validate_fact` in `commerce_common/memory.py`. A key may have at most 64 characters and a value at most 200, and the category must be one of the three `MemoryCategory` values.

3. **Choose the filter.** The `MemoryWriteFilter` refuses identifier-shaped values by default. Use `memory_blocked_patterns` to add patterns. Supplying a filter with `checks` replaces the default one (`MemoryRuntime.build`).

4. **Check how your path extracts.** A rule enforced inside a tool call holds on all three execution paths, since they share one executor. Post-turn extraction varies by path: the Messages API runtimes run it through `update_memory`, the SDK host calls the runtime, and the hosted path writes through `save_memory` only. Extraction reads the user and assistant text of the last exchange (`transcript_text` in `commerce_common/turn.py`), and `extract_and_store` discards its batch when the subject was purged meanwhile.

5. **Set retention and deletion.** `memory_retention_days` (applied by `with_retention`), `MemoryStore.delete_fact`, `MemoryStore.clear` and `enable_memory` hold on every path and leave prompt and tool bytes unchanged. The examples expose read and delete routes with `install_memory_routes` in `examples/demo_common/memory.py`. Call `clear` as part of account deletion.